**Radix Underwriting: an overview of the plugin**

Radix Underwriting is a plugin in the Claude marketplace. It supplies skills for working with the Radix Underwriting MCP server (MCP stands for Model Context Protocol), and it ships with the connection to that server already bundled, so the skills and the link to the server come in one package.

The connection is a connector that carries the same name as the plugin, Radix Underwriting. It connects to the address underwriting-mcp.radix.com.

Four skills come with the plugin:

- create-deal-from-docs
- expense-benchmark
- occupancy-forecast
- rent-roll-compare

All four are organized around a Radix deal, the record of a property in Radix. The skill that produces such a record is create-deal-from-docs. It creates a deal and fills it in from whatever material the user has about the property. That material may be an offering memorandum (abbreviated OM), a flyer, a teaser or email from a broker, or the property's website. It may also be as little as a rent roll, a T12, or the two together. A rent roll is a property's list of units, leases and rents, and a T12 is a statement of its trailing twelve months of operating results.

The other three skills analyze a Radix deal. Their names point to their subjects: operating expenses, future occupancy, and the differences between two rent rolls.